**Q: We had a Legacy ZDR arrangement, then moved a workspace to Enterprise Frontier Safeguards. That should unlock the Claude Batch API there, shouldn't it?**

It doesn't. On Claude Platform, the Batch API works with Anthropic Human Review off (that is, without Anthropic's reviewers examining safety monitoring findings) unless your organization has a Legacy Zero Data Retention (ZDR) arrangement. The exception also reaches workspaces that have moved to Enterprise Frontier Safeguards (EFS), which always have Anthropic Human Review off.

If your organization has that arrangement, there are two alternatives: send the requests through the Messages API, or submit batches from a workspace where Anthropic Human Review is on.